An airline's training department wants to stop staff from attaching course decks labeled "Draft" on claude.ai. The developer's screening server is small, and she doesn't want it receiving whole slide decks just to read a tag.

File checks, an Inference hooks feature in beta for Claude Enterprise organizations, handle this without moving the deck. Each check sends the organization's AI security server a request called a file frame. The frame holds the file's metadata and sensitivity labels either way, and it holds the file's content only if **Send file content** is on.

She leaves **Send file content** off, reads the Microsoft Purview sensitivity labels (MIP labels) from the frame, and returns `deny` for the draft label and `allow` otherwise. A later rule that has to inspect what's inside a file would need the setting turned on, because the frame carries no content without it.